An office manager finds a freshly drafted AI policy on the shared drive and asks whether she can email it to all staff. A draft from the policy-starter skill, part of the ai-governance-legal plugin in Anthropic's claude-for-legal repository, answers that in its first line:

```
DRAFT FOR INTERNAL LEGAL REVIEW — NOT FOR DISTRIBUTION
```

The header goes on to state that the document is not for adoption, distribution, posting or reliance until it has been reviewed, adapted and approved. The approver comes from the governance team section of the practice profile, the file describing the team, and is an attorney, the GC, the managing partner or the executive committee. Inside the draft, every choice point carries a `[review]` flag, because the skill presents options and the user has to decide.